**What actually is a "skill" for Claude? Is it a piece of software I have to install?**

Anthropic's "The Complete Guide to Building Skills for Claude" defines a skill as a set of instructions that teaches Claude how to handle specific tasks or workflows. Those instructions come packaged as a simple folder. The substance of a skill, then, is guidance for Claude, and the folder is the container that holds it. Each skill is aimed at particular work, meaning a task or workflow you want Claude to handle in a certain way. The guide's exact wording is "a set of instructions - packaged as a simple folder - that teaches Claude how to handle specific tasks or workflows."